Late on a Friday, an on-call engineer named Wen needs to check from a bare terminal whether her team's scheduled Claude agent fired. She has curl and the team's Anthropic API key in an environment variable, and nothing else installed.

That is enough to call List Deployment Runs on the Claude API. This Managed Agents beta endpoint lists the records of each time a deployment fired. The API key goes in the `Authorization` header as a bearer token, alongside the version and beta headers:

```bash
curl https://api.anthropic.com/v1/deployment_runs \
    -H 'anthropic-version: 2026-10-21' \
    -H 'anthropic-beta: managed-agents-2026-04-01' \
    -H "Authorization: Bearer $ANTHROPIC_API_KEY"
```

The last header uses double quotes so that the shell expands `$ANTHROPIC_API_KEY`. This form is for `api.anthropic.com`; Claude Platform on AWS and Google Cloud (Anthropic managed) use their own URLs and cloud credentials.